**What to do with an `slws_` ID**

An ID that begins with `slws_` identifies a Slack workspace inside the Claude Tag API, and a lookup by Slack's own workspace ID produces it. With that value in hand, a Python program can fetch the workspace's record and inspect settings such as `instructions`. The endpoint is Get Slack Workspace. The API is in beta, and only Claude Enterprise organizations have it.

```python
import anthropic

client = anthropic.Anthropic()
workspace_id = "slws_011CZkZnWa7xPc3uJfZe5LgT"

workspace = client.beta.organization.claude_tag.slack_workspaces.retrieve(workspace_id)
print(workspace.settings.instructions)
```